Connections in Claude Tag are the tools an admin has linked for a particular Slack channel, such as GitHub or Drive. A channel with more of them produces more useful results, since Claude can join more sources together. Each connection is scoped to the agent's identity, so granting connections to a channel does not expose anyone's personal data.